**Q: Cookbook RAG reranker: how many docs fetched, how many kept, and where do I change it?**

The defaults are 20 fetched and 3 kept. In the Claude Cookbook guide "Retrieval augmented generation" (July 2, 2024), the Python function `retrieve_advanced` controls both numbers. `initial_k` sets how many candidates come from the vector database, and `k` sets how many survive reranking by Claude.

```python
def retrieve_advanced(
    query: str, db: SummaryIndexedVectorDB, k: int = 3, initial_k: int = 20
) -> tuple[list[dict], str]:
    initial_results = db.search(query, k=initial_k)
    reranked_results = rerank_results(query, initial_results, k=k)
    ...  # build new_context from reranked_results
    return reranked_results, new_context
```

`SummaryIndexedVectorDB` is the guide's summary-indexed vector database class, and `rerank_results` is its function that asks Claude to select and order documents. The return value is a pair: the reranked results and a new context string built from them.